**Domain check on changes to a live Linked billing app**

The Claude Console's domain check for a live Linked billing app (Claude Platform OAuth, beta) can ask for proof only after the homepage or a redirect URI is changed. It then examines all of the app's domains, including unchanged ones, and names each that no proven domain of the organization covers. After such a change, redirect URIs may be on domains other than the homepage's, provided the organization proves each. With invoiced billing, no domain check follows a change.